Something that happens on a user's computer and never gets sent to the Claude API leaves no trace in a session transcript. The reason is the point of capture: Anthropic records these sessions as their requests arrive at the Claude API, not by observing the device. This boundary applies to the local sessions that the Compliance API returns, for example Cowork or Claude Code running on the machine of a user signed in with a Claude Enterprise account.